**What type comes back from `client.messages().batches().list()` in Java, and can I put it in a for-each?**

On the synchronous client of the Anthropic Java SDK, that call returns a `BatchListPage`, found in the `com.anthropic.models.messages.batches` package. For a for-each loop, call `autoPager()` on it first. The result is an Iterable of `MessageBatch` objects, and it loads further pages as the loop needs them, so the loop reaches every batch on every page.

```java
import com.anthropic.models.messages.batches.BatchListPage;
import com.anthropic.models.messages.batches.MessageBatch;

BatchListPage page = client.messages().batches().list();

for (MessageBatch batch : page.autoPager()) {
    IO.println(batch);
}
```

The example uses JDK 25's `IO.println`. The SDK runs on Java 8 and later, and on an earlier JDK you write `System.out.println` there.